Not every Claude capability is part of the standard API yet. Experimental features and new model capabilities can still be reached early, provided the request opts in to them. Clearing old tool results or earlier thinking blocks from a conversation, known as context editing, is one such case, and its opt-in value is `context-management-2025-06-27`. Claude Platform calls a value of this kind a beta header.